Step 5a (Payroll cross-check) is a conditional step in month-end-prep, a skill in Anthropic's Small Business plugin. It runs only when a payroll connector is connected, and the two that qualify are Gusto and QuickBooks Payroll. The skill treats them as peers and uses whichever is connected. If neither is present, Claude is told to skip the step and to say that the close packet, the files exported at the end of the monthly close, carries no payroll column.